Access Transparency can be turned on by the act of attaching a customer-managed encryption key (CMEK). A CMEK key is one that an organization holds in AWS KMS, Google Cloud KMS, or Azure Key Vault and that Anthropic uses to encrypt certain data at rest that Claude stores. When the attachment turns Access Transparency on, the scope is either the whole organization or one workspace.